**Learning about breakout room privilege changes in a Windows Zoom Video SDK app**

A Windows app built on the Zoom Video SDK finds out about its user's breakout room privileges through its delegate, the class that implements `IZoomVideoSDKDelegate`. The SDK calls breakout rooms subsessions. Gaining manager privilege triggers `onSubSessionManagerHandle`, whose parameter is `pManager`. Participant privileges are reported in both directions, on gain and on loss, through `onSubSessionParticipantHandle`, whose parameter is `pParticipant`.

```cpp
void onSubSessionManagerHandle(IZoomVideoSDKSubSessionManager* pManager) override {}
void onSubSessionParticipantHandle(IZoomVideoSDKSubSessionParticipant* pParticipant) override {}
```